To forecast the cost of a Claude API call in which Claude reasons first, sort the reasoning tokens by when they were produced. Reasoning generated during this call goes in the output column at the model's output rate, visible in the response or not. Reasoning from previous turns that is still in the context goes in the input column at the input rate. No third column is needed, since the thinking feature is not priced separately.